Imagine a developer starting a new Claude API project and deciding which model to test. For most workloads the answer is the newest Claude Opus model. If results disappoint, the next experiment is the same Claude Opus model at higher effort, measured with the project's own evals. A gap that remains after that experiment is the signal to move to Claude Fable 5.2 (`claude-fable-5-2`), which is built for demanding reasoning and long-horizon agentic work.